**Setting up MCP Registry publishing from a Windows machine**

Publishing a Model Context Protocol (MCP) server to the MCP Registry (currently in preview) from Windows starts in PowerShell. Choose `arm64` on an Arm64 process architecture and `amd64` otherwise, fetch the matching archive from the latest GitHub release with `Invoke-WebRequest`, and unpack the executable with `tar`:

```powershell
$arch = if ([System.Runtime.InteropServices.RuntimeInformation]::ProcessArchitecture -eq "Arm64") { "arm64" } else { "amd64" }; Invoke-WebRequest -Uri "https://github.com/modelcontextprotocol/registry/releases/latest/download/mcp-publisher_windows_$arch.tar.gz" -OutFile "mcp-publisher.tar.gz"; tar xf mcp-publisher.tar.gz mcp-publisher.exe; rm mcp-publisher.tar.gz
```

The extracted file must then go into a directory that is in your PATH. That file is `mcp-publisher.exe`, the Registry's official publishing CLI.